An invoice-extraction service sets `output_config.format` on every Claude API call. After a refusal, it attaches the half-finished answer as an assistant message and retries on another model with the refusal's token. The result is a 400:

```text
fallback_credit_token: the appended-assistant retry form is not available for requests with output_format set; resend the original request body (without the appended assistant message) to redeem this token.
```

Fallback credit (beta header `fallback-credit-2026-07-01`) doesn't allow continuing a partial response when the request set an output format. A `tool_choice` of `any` or `tool` rules it out too, and that error says "with a forced tool_choice" instead.

For either error, resend the original request body without the appended assistant message and keep the token. The exception is a request where server tools also ran, whose token can't be redeemed in either form.